A developer running a Claude-powered travel-booking assistant sees the bill climb and spends a weekend shortening the system prompt. The per-conversation cost barely moves.

When cutting cost in an app built on the Claude API, the thing to look at is how many extra actions the prompt causes. Cost scales with those actions, while prompt length matters much less. In one measured decomposition, a single additional tool round (one more cycle of the model calling a tool and reading the result) added roughly a third of the per-case cost. Longer text that triggered nothing was nearly free, on the condition that it was cached.

The developer should first confirm that prompt caching works: `cache_read_input_tokens` should be nonzero in responses. After that, the useful work is finding instructions that send the assistant into another flight or hotel lookup, and re-measuring on the app's own eval.